**Q: I'm new to grants and government bids. Which IDs and registrations does the grant-rfp-writer skill in Anthropic's Small Business plugin want on file, and why each one?**

The skill's organization profile lists seven identity and registration fields, each with its own reason:

- **Legal name and entity type:** eligibility turns on it constantly.
- **EIN:** nearly every application requires it.
- **UEI (Unique Entity ID):** it is mandatory for federal awards.
- **CAGE code:** it is used for federal contracting.
- **SAM.gov status and expiry:** an expired registration is an instant disqualification.
- **State charity registration:** most states require it to solicit funds.
- **501(c)(3) determination letter:** it is attached to nearly every foundation application.

The profile is built once, and every later step of grant-rfp-writer reads these fields from it.